Whether a Claude API model ID ends in a date depends on the model's generation. From the Claude 4.6 generation onward the IDs are dateless, while models older than that generation carry a snapshot date as the last segment. Claude Haiku 4.5 is one of the older models, so its ID is `claude-haiku-4-5-20251001`. The general form of these dated IDs is:

```text
claude-{name}-{major}-{minor}-{YYYYMMDD}
```